# How to Shorten What a Claude API Agent Writes

These steps apply to an agent loop on the Claude API, in which the model calls tools across several requests before it delivers a result.

**1. Give the agent a tool for submitting its final answer.** Define a tool whose schema is the output format you want, and have the model call it when the work is done. For an agent, this is the tightest output shape available. A research agent's submit tool, for example, could take a finding and a list of sources.

**2. Find out who reads the text between tool calls.** Agents often write commentary such as "Next I will open the second file." If no person reads it, an instruction not to write it is a candidate latency change.

**3. Check how your target model returns those notes.** Some Claude models write progress updates, and on those models the between-call notes come back as thinking blocks. Confirm whether your model is one of them, and read its migration notes, before writing the instruction.

**4. Test the no-commentary instruction instead of assuming it is free.** Commentary can help keep the model on track during long tasks, so removing it can lower quality. Run your eval, a scored set of test tasks, with and without the instruction.

**5. Use a responsive eval for multi-turn agents.** When a user talks with the agent over several turns, shorter replies alter what that user sees, and the conversation can take a different course as a result. Measure this on an eval whose user turns respond to the agent's actual replies.